An admin dashboard for a language-tutoring service shows a green badge, "reasoning survives summarization", whenever the Models API says a Claude model supports compaction. The badge claims more than the field does.

`capabilities.compaction`, read from the Models API with the beta header for `compact-2026-09-04`, answers one question: whether the model supports on-demand compaction at all. It says nothing about the append-only form, the variant in which preserved `thinking` blocks in the kept turns stay valid.

Support for that form depends on both model and platform. The list is in the Availability section of `https://platform.claude.com/docs/en/build-with-claude/compaction-thinking-blocks`, and a model not listed for a platform should be treated as lacking the form there. The dashboard can use `capabilities.compaction` for a plain "supports compaction" badge and drive the stronger badge from a table maintained from that page.